For a stock-photo agency's internal console, a developer is adding a dropdown that lets staff choose how hard the model works, and it must serve several Claude models. He needs the choices, the default, and whether one label means the same thing everywhere.

The setting is effort. Claude Fable 5.2 has five levels: `low`, `medium`, `high`, `xhigh`, and `max`. Its default on the Claude API is `high`, so that is the entry to preselect. The order of the dropdown can be shared, because effort levels rank the same way across Claude models. The meaning can't be assumed to match, though: the amount of thinking at a given level can differ by model. A `medium` that worked for caption writing on Claude Fable 5.1 or Claude Opus 5.5 should be retested on Claude Fable 5.2 with the agency's own evals.